Having opened the user's temporary folder for writing, a Mac fleet administrator at an architecture practice realizes that other software keeps files there too. Her corporate launcher starts Claude Code for Code sessions in Claude Desktop on 3P inside a `sandbox-exec` profile, but Claude Desktop and macOS's developer tools use files in that same folder from outside the sandbox.

To keep Claude's commands from changing those files, she adds one deny rule to the profile:

```text
(deny file-write* (regex #"^/private/var/folders/[^/]+/[^/]+/T/(\.?com\.anthropic\.|android-setup\.|ccd-|claude-|dxt-|hlsp-|mcpb-|xcrun_db)"))
```

Position matters: the rule goes after the rules that allow writes. It targets names in the temporary folder that begin with the listed prefixes, such as `ccd-`, `claude-`, `mcpb-` and `xcrun_db`. Commands can still change files that other programs keep in the folder under names that the pattern doesn't match.